An exit code of 0 does not show that a work item was freed in Anthropic's openshell-policy quickstart, because `resume` returns it in either case. The audit record is also incomplete: a stop is the only kind of refusal that reaches the ledger. On the sandbox side, nothing is ever deleted. For that, the architecture document offers an idea: track only sandboxes that are running and release a stopped one's stream after it drains, a change to the collector.